A finance analyst on Claude Enterprise has two jobs today: polish the wording of a quarterly memo, and build a multi-step script that reconciles ledgers from several systems. She asks a colleague which Claude model to pick for each.

Anthropic's suggested guidance for Enterprise users splits these cleanly. Claude Sonnet is for everyday work: it is fast, highly capable and designed for well-scoped tasks such as writing, analysis and Q&A. The memo belongs there.

Claude Opus is for harder, more complex work, including coding and agentic tasks, where Claude carries out several steps toward a goal. It fits a genuinely complex multi-step problem, or any case where quality matters more than speed. The reconciliation script is an Opus job. Admins can pass this same split on to their users when explaining model choice.